**Stopping and later re-enabling Access Transparency**

An organization that leaves Access Transparency and comes back picks up the record it already had, and a consistency proof from a checkpoint before the break reaches one after it. In the meantime Anthropic deletes nothing, and the endpoints used for reading and verifying remain the same. The record that carries on across such a period is the organization's transparency log, which is in beta and read through the Compliance API.